**Q: Can I check once whether Claude supports files and cache the answer?**

No, read it on every call. With the experimental `io.modelcontextprotocol/files` extension for Claude connectors, each `tools/call` request of MCP revision 2026-07-28 can declare `upload`, `download`, both, or neither in `params._meta`. This `_meta` value declares both:

```json
{
  "io.modelcontextprotocol/clientCapabilities": {
    "extensions": {
      "io.modelcontextprotocol/files": { "upload": {}, "download": {} }
    }
  }
}
```

Your MCP server should handle two special cases. A request of an older revision counts as declaring neither capability. If the declaration has a `revision` field with a value that you don't know, treat the extension as not declared.